**Q: We set a managed `availableModels` list for Claude Code, but people who pick "Default" still seem able to land on a model we haven't approved. Is there a way to close that?**

Yes. Claude Code 2.1.175 (June 12, 2026) added a managed setting called `enforceAvailableModels` for this case. With it enabled, the `availableModels` allowlist also applies to the Default model choice: if Default would resolve to a model outside the list, Claude Code falls back to the first allowed model. The order of your list therefore matters, because the first entry is what those users get.

The setting closes a second gap as well. Once it is on, user settings and project settings can no longer widen a managed `availableModels` list by adding models of their own.